Headings like "6 posts on retrieval" top every section of the roundup that a customer-support chatbot team generates for itself. Readers learn how much was written and nothing about what was found.

The prompt in the Field monitor quickstart for Claude Managed Agents addresses this in its second step. Results are clustered by theme, not by source, and each cluster is named for the claim or shift it represents:

```text
2. Cluster by theme - not by source. Name clusters by the claim or shift, e.g. "inference-time scaling beats more params for reasoning" not "5 papers about o-series models".
```

The first example title states a finding, while the second only counts papers. Under this rule an arXiv paper and a Hacker News post making the same argument belong in one cluster. The team puts this step into the body of its own `agent.md`.